**`input_schema` and the bash tool**

`input_schema` is a field that developers leave out when they define the Claude API bash tool (`bash_20250124`). The tool is schema-less: the description of its inputs is built into Claude's model, and a developer cannot modify it. The definition consists of the required `type` and `name` fields:

```json
{"type": "bash_20250124", "name": "bash"}
```